"Local video/audio not starting" is an entry in the Zoom plugin's Android troubleshooting guide for the Zoom Video SDK; the plugin is partner-built and lives in Anthropic's knowledge-work-plugins repository. For an app whose own video or audio fails to start, the entry says to check runtime permissions and the operating system's privacy controls. It also addresses timing: the calls that start media must happen after the join has succeeded, not before.